Dangerous bash commands, debug code in production files and hardcoded credentials are three examples of behavior that a Claude user may want stopped or flagged. A rule written for the Hookify plugin can handle such cases either by giving a warning or by blocking the behavior. These rules act as custom guardrails for Claude and are kept in simple markdown files.